**Finding out why a TypeScript prompt generator failed**

Catching, logging and rethrowing inside the generator is how a TypeScript Claude Agent SDK app learns what went wrong in the async generator that streams its input to `query()`:

```typescript
async function* messages() {
  try {
    // produce and yield messages
  } catch (error) {
    console.error("generator failed:", error);
    throw error;
  }
}
```

This step is needed because the loop over `query()` reports only `Operation aborted` or `Claude Code process aborted by user`. The generator's own message is absent from that `AbortError`.